`run-evals.sh` is the script that Anthropic's launch-your-agent skill uses to run the held-back eval cases, the founder's test cases other than case 1. It is fired only once a version of the Claude Managed Agents agent passes grading, and it targets that winning version. The cases run as parallel background tasks, so the conversation between Claude and the founder continues in the meantime.